A platform lead at a robotics startup has cancelled the key for one of her Claude Code runner pools. She has started a checklist of the individual tokens issued under that key, planning to cancel each one by hand.

That extra work is unnecessary for tokens that descend from the key. Revoking a Claude Code runner pool key also revokes every runner token and every session token delegated from it. The Claude Compliance API records the event as a `claude_code_credential_revoked` activity, which she can fetch from `GET /v1/compliance/activities` with `activity_types[]=claude_code_credential_revoked`. The `jti` field carries the identifier of the revoked key. She should keep in mind that `credential_type` describes only the target, such as `runner_pool_key`, and not the runner and session tokens that were revoked along with it.